A site supervisor with a bandaged hand has started speaking his requests to Claude in Word instead of typing them. His company's network technician sees a steady stream of traffic from that laptop whenever he talks and asks whether the speech is turned into text locally.

It is not. The supervisor is using dictation in Claude for M365. With a Claude account sign-in, the dictated audio is streamed, while the user dictates, through Anthropic's server at `pivot.claude.ai` to Anthropic's transcription service. The transcribed text returns the same way, from the transcription service back through `pivot.claude.ai`.

During dictation the user's Claude account token also goes to `pivot.claude.ai`, which uses it to open the connection to the transcription service. The technician can expect the audio on that host, which is also the address that serves every Claude for M365 add-in.